**Q: My colleague sees "Stale sandbox mask files left by a killed session", I see different wording, and an old install of Claude Code shows nothing. Three separate issues?**

It's one issue across three version ranges. Mask files are 0-byte read-only placeholders at paths the sandbox denies writes to, on Linux and WSL2 with sandboxing and filesystem isolation on.

Before v2.1.309, the warning used your colleague's text, `Stale sandbox mask files left by a killed session`. The current wording is `Sandbox mask files left behind at write-deny paths`. Before v2.1.257, `claude doctor` didn't flag the files at all. Silence on that old install therefore proves nothing: versions earlier than v2.1.257 leave the same placeholders behind when a session is killed, and `claude doctor` simply doesn't report them.